The clinical trials MCP server is a required prerequisite of the clinical-trial-protocol-skill in Anthropic's life-sciences repository. It supplies the tools `search_clinical_trials` and `get_trial_details`. There are two ways to install it: drag and drop a `.mcpb` file into Claude Desktop, or configure it manually in Claude Desktop settings. Step 1 of the skill, Research Similar Protocols, automatically tests MCP connectivity at startup.